**Stateless webhook ingress and consumer concurrency limits**

Stateless webhook ingress and queue consumer concurrency limits are two scaling recommendations in the Zoom plugin's distributed meeting fallback reference. Webhook ingress, the service that verifies incoming Zoom webhooks and places them on a queue, should hold no state, which makes horizontal autoscaling safe behind L4/L7 (layer 4 or layer 7) load balancers. Concurrency limits on the queue consumers are there to protect downstream Zoom API quotas.